**Conflation in eval harnesses**

An eval harness is the code that sets up, runs and records each trial of an evaluation: everything around the model call. The eval-audit-and-sweep skill, from Anthropic's "Picking the Right Model" workshop at Code with Claude, covers harness design in its Phase 1 audit checklist, `references/audit.md`. The checklist names conflation as the central failure mode. Conflation happens when a non-model artifact, such as an infra error, a truncated response, a broken tool or a retry delay, lands in the same column as a genuine model result. The eval then attributes to the model something that belongs to the plumbing.

Infrastructure failures are one form. The checklist lists timeouts, out-of-memory kills, API or rate-limit errors, parsing errors on the model's output, responses cut off by the output-token cap, tools that threw exceptions, crashed sandboxes and graders that failed to run. Silently scoring any of these as 0, or as "pass", contaminates the headline number. The remedy is a status or error field in the result schema, distinct from `passed=False`. Infra failures can then be filtered, counted and retried separately, and the pass rate covers only trials with a scorable answer.

A second form merges "no answer" with "negative answer". A model asserting "no matching records found" has made a claim; an empty response, crash, truncated stream or unparseable output has not. Under a shared label, a model that errors on every input can tie with one that correctly found nothing. Detection, classification and retrieval evals, where "none" is valid, deserve the closest look.

Clipping is a third form. Claude is told to compare the longest prompt and longest plausible correct answer against the configured context window and output-token cap. Running out of output budget mid-answer is a harness-config failure, easily misread as the model choosing to stop, and especially common in agentic evals.